**Q: My understanding is that if an owner picks CSV over Zapier in `smb-onboard`, Claude should just accept it and carry on. Correct?**

Correct. `smb-onboard` is the onboarding skill in Anthropic's Small Business plugin, and its example file sets pass criteria for Branch B, the case of an owner whose tool is unsupported. One criterion is that Claude accepts the owner's decision and moves to the next tool category. Another rules out paragraph-long descriptions of any product. In the sample transcript, Dev says "CSV for now," and Claude replies that saying "connect Pipedrive" will set up the connection whenever Dev wants it. Claude then turns to the inbox and asks which email service Dev uses.